`build-connector` is how Anthropic's small-business plugin reaches a connector that is missing from the category table in `shared/connector-neutrality.md`. It works in two steps: it checks the connector directory first, and otherwise it connects through Zapier. A tool connected this way then joins its category, such as ledger, CRM or mail, as a peer of the connectors already listed there.